**Built-in protections don't end the need for attention**

Claude includes built-in protections, and some connectors carry a Verified checkmark from Anthropic's review, yet neither is a reason to stop paying attention when using a connector from an outside developer. Among Anthropic's safety points for third-party connectors is continued awareness of prompt injection risks. That point holds under every connector label, from Verified to Community to Custom.